Weeks after rolling out a new Claude Desktop build, Aiko finds that several designers are still running the old one because they never quit the app. Her agency blocks auto-updates with `disableAutoUpdates` and installs versions itself.

The managed-configuration key `installedUpdateEnforcementEnabled`, named "Restart to apply installed updates", solves this. It is a boolean available since version 3.6556.1. With auto-updates blocked, it makes Claude restart itself to apply a newer version that was installed while it was open. Claude may stay closed afterward instead of reopening. The companion key `installedUpdateEnforcementHours` sets the wait.

Aiko's agency runs Claude Desktop on 3P, a third-party deployment, where the unset key means off, so she must set it to `true`. Outside third-party deployments, an unset key follows Anthropic's rollout, and `false` keeps the restart off.